Claude Tag's custom instructions field, which holds standing guidance for Claude in Slack, accepts plain text and inserts it as written. It has no include or template syntax. Text such as `{{include:...}}` is passed through literally and pulls in nothing. A repository's `CLAUDE.md` reaches Claude by another route: grant the repository, then name it in the request. The `CLAUDE.md` file loads after the clone completes.